**Summarizing tool-runner history past a token threshold (Anthropic TypeScript SDK)**

When a tool loop keeps growing, a common approach is to watch `usage.input_tokens` on each yielded message and ask for compaction (replacing the history with a summary) after it passes a limit. With a runner from `anthropic.beta.messages.toolRunner()`, the method to call is `runner.compactBeforeNextTurn()`, and the runner handles the rest. One setup step is yours: the runner must have been created with `betas: ['compact-2026-09-04']`, because it never supplies that beta itself.

```ts
// runner was created with betas: ['compact-2026-09-04']
for await (const message of runner) {
  if (message.usage.input_tokens > 100_000) runner.compactBeforeNextTurn();
}
```